When a script that creates or edits Claude Tag bundles gets an error back, it can often tell why by reading a code in the response. A bundle is the set of credentials, domain entries and instructions attached to a Slack channel for Claude, and its endpoints live under `https://api.anthropic.com/v1/organizations/claude_tag` in a beta API limited to Claude Enterprise organizations. A missing key scope shows up as `api_key_scope_missing`, and hitting the bundle limit shows up as `bundle_limit_exceeded`. Not every error carries such a code, but when one does, it sits at `error.details.error_code`.